"What does AI know about me?" is a 5-minute video tutorial on Claude Academy. Its subject is the question in its title: once a person gives an AI details about themselves, what does the AI actually know? The tutorial treats this as a matter of where shared information goes and how long it stays there.